**Code review: retrying a blocked Claude Fable 5 turn on Claude Opus 4.8 (Python SDK)**

The app does client-side fallback with its own code. The original Fable 5 call used `system`, `messages` and `tools`. The submitted retry:

```python
credit = blocked.stop_details.fallback_credit_token
retry = client.beta.messages.create(
    model="claude-opus-4-8",
    max_tokens=1024,
    system=system + " Be brief.",
    messages=messages,
    extra_body={"fallback_credit_token": credit},
)
```

**Comment 1: the beta header is missing.** Redeeming a fallback credit token requires `anthropic-beta: fallback-credit-2026-06-01`, which the Python SDK takes as `betas=["fallback-credit-2026-06-01"]`.

**Comment 2: the prompt changed.** The retry edits `system` and drops `tools`. All three prompt-shaping fields, `system`, `messages` and `tools`, must match the blocked request exactly.

**Comment 3: the token may be absent.** It is `null` unless the blocked request had a billable cached prefix. Attach the header and the parameter only when the value is not `None`.

```python
details = blocked.stop_details
credit = getattr(details, "fallback_credit_token", None) if details else None

kwargs = {
    "model": "claude-opus-4-8",
    "max_tokens": 1024,
    "system": system,
    "messages": messages,
    "tools": tools,
}
if credit is not None:
    kwargs["betas"] = ["fallback-credit-2026-06-01"]
    kwargs["extra_body"] = {"fallback_credit_token": credit}
retry = client.beta.messages.create(**kwargs)
```

**Why it matters.** Without server-side fallback, the token is the way to get reduced pricing. A redeemed token prices the prefix cached on Fable 5 as a cache read, 10% of the base input-token price for these Opus 4.8 tokens. A model switch is otherwise a cache write, costing 1.25× base with the 5-minute TTL or 2× with the 60-minute TTL. The revised call costs what it would have if Opus had handled the conversation all along.